When a self-paced `/loop` in Claude Code needs a prompt to fire once after a wait, the wait can be no shorter than 60 seconds and no longer than 3600 seconds. The runtime enforces those bounds by clamping `delaySeconds`, so a request for 10 seconds becomes 60 and a request for 7200 becomes 3600. The tool behind this one-shot delayed prompt is `ScheduleWakeup`, whose input type is part of the TypeScript Agent SDK.